Some transactions never reach a ledger account, and the account that handles swaps looks lopsided; a finance operations lead wants to find out why. The tres-erp-rule-suggestions skill in the TRES Finance plugin has Claude study the presync report, an XLSX export of how current ERP rules map transactions to accounts, in four ways. First, `no_account_matched` errors are direct input for rule gaps. Second, the distribution of the `COA Mapping Rule` column (COA meaning chart of accounts) shows which rules are active and how much falls to the default. Third, debit and credit per account validates whether the mapping makes accounting sense. Fourth, clearing account net balances flag imbalanced clearing flows. The lead's unmatched transactions belong to the first check, and her lopsided swap account to the fourth.